The `instructions` field on a `compact_20260112` edit tells server-side compaction in the Claude Messages API (beta `compact-2026-01-12`) what its summary has to preserve. Compaction summarizes the conversation at a token threshold, and its default summarization prompt is task-agnostic by design, so it does not know which details a given task depends on. For a benchmark run, a developer uses `instructions` to say that the original question and the answer-format instruction must survive.